**Table documentation standard in data-context-extractor**

The data-context-extractor skill, part of the data plugin in Anthropic's anthropics/knowledge-work-plugins repository, lists seven items that table documentation should include in the reference files of a generated data analysis skill. Location is the full table path. Description says what the table contains and when to use it. Primary Key explains how to uniquely identify rows. Update Frequency states how often data refreshes. The remaining three are Key Columns, Relationships (how the table joins to others) and Sample Queries.